An estimator opens a freshly processed request for quote and finds no drafted questions for the customer. He cannot tell whether there was nothing to ask or whether the process stopped early.

The intake form in the claude-for-manufacturing plugin, emitted by the `customer-inquiry-intake` skill, has a field for this case. `hard_disqualifier_stopped` is a required boolean, so it appears on every form. It is true when the constraint check ended the sequence before questions were drafted.

If he sees it set to true, the questions are absent because the constraint check cut the sequence short. The form's `constraint_violations` list, required whenever a recommendation is set, gives each constraint with the requested value, the plant capability, the source and an `is_hard_disqualifier` marker.